Most Zoom RTMS use cases are best served by giving each media type its own connection, according to the Zoom plugin's RTMS connection reference in Anthropic's knowledge-work-plugins repository. The arrangement works because the media server accepts several connections with different media types. The reference names this layout Split mode, in contrast to Unified mode, which puts all media on a single connection.